**Who said what: BrainLogic's leaders on Claude and Zapia**

Anthropic's case study on Zapia, an AI commerce assistant that Latin American consumers use through messaging apps like WhatsApp, quotes two people from BrainLogic, the startup behind it. Zapia uses Claude on Google Cloud.

**Nicolás Loeff, CTO, on regional speech.** Loeff said that Claude, whose version he did not name, "understands the particularities of each region and speaks differently to a user in Uruguay versus Colombia." This mattered because localization was a crucial requirement for Zapia. In the case study's telling, other large language models managed general conversation but did not have Claude's nuanced understanding of Latin American cultures, dialects and commerce norms.

**Juan Olloniego, Head of Engineering, on the small model.** Olloniego judged the reasoning of Claude Haiku, which the case study calls the smallest and fastest model in the Claude family, to be high quality. The result surprised the team: "We didn't expect smaller models to perform so close to the larger ones."

**Loeff on what comes next.** His forecast returned to the theme of dialect. "AI will help people in remote regions without access to most services but with a cell phone connection," he said. "They can talk to a personal AI assistant about their problems and get responses in their own dialect and cultural context." He went on: "AI has the potential to democratize high-quality services across Latin America, regardless of location or economic status." These last statements are Loeff's predictions, not measured results.